**Six rows that describe a math check**

Six rows, always in the same sequence, describe a formative math check built by Claude under these instructions. `Standard` comes first, followed by `Grade`, then `Rigor`, then `Learning goal`, then `Prerequisite standards`, and finally `Leads to`. Together they form what is called the meta block, whose templates live in `references/output.md`. The ordering rule comes from the math reference file, `references/math.md`, of the `k12-check-for-understanding` skill, which Anthropic publishes in the `k12-teacher-skills` repository on GitHub.